Each risk detection alert from a self-hosted Claude Managed Agents server needs a sender address, and the server has no default for it. Supply a plain address such as `cma-server@example.com`, because a display name isn't allowed in the value. The required setting that holds the sender is `mail.from`, which corresponds to the environment variable `CMA_MAIL__FROM`.